The support-desk example in the single agent loop kit, a support agent with a router and six subagents, received five changes after both real-model runs, all checked offline only. Each task names the customer who is signed in. The runner checks task ids. A subagent's write needs a write gate. The router refuses a call it did not declare. And `single_loop/`, the version of the example after migration to one agent loop, checks who owns a record.